**Q: Someone on my team mentioned that TRES can track activity for an asset from balance changes. How is that switched on, and how do I say which assets it covers?**

TRES calls this balance rollup, or balance diff. Balance-diff-based activity tracking for specific assets is enabled by passing `balanceRollupSettings` to the `setPlatformSettings` mutation, as the tres-settings-management skill in the TRES Finance plugin shows:

```graphql
mutation {
  setPlatformSettings(
    platform: ARBITRUM
    internalAccountId: 714128
    balanceRollupSettings: {
      assetIdentifiers: ["native"]
      interval: DAILY
    }
  ) {
    settingsId
    platformSettings {
      balanceRollupSettings { assetIdentifiers interval }
    }
  }
}
```

The assets go in the `assetIdentifiers` list. Use `"native"` for the chain's native asset, or contract addresses for tokens. This example applies a `DAILY` interval to one wallet on Arbitrum.